**Q: Thinking of trying our own KMS key on an Enterprise Frontier Safeguards workspace and detaching it if it's a hassle. Reasonable?**

Detaching isn't available, because attaching a key to a workspace is permanent. Review the limitations of customer-managed keys before you save or create the workspace.

If you go ahead with Enterprise Frontier Safeguards (EFS, in beta) on Claude Models on Google Cloud (Anthropic managed), your organization needs customer-managed keys turned on. The order is:

1. Create a customer-managed key in Google Cloud KMS. Use a different key from your bucket's own key, which is created with the bucket.
2. Register it with Anthropic under **Encryption keys** on the Claude Console's Data retention page, with **Organization** selected.
3. When turning on EFS for the workspace, select it under **Encryption key**.

A workspace with no key of yours uses an Anthropic-managed key.